**Why does my MCP tool hook do nothing at startup?**

*I attached an `mcp_tool` hook to `SessionStart`, launched Claude Code, and the tool was never called. Same with `--resume`. Is my config broken?*

Probably not; this is a matter of timing. `SessionStart` at launch, including launches with `--continue` or `--resume`, fires before the session's MCP servers are available to hooks. Every `Setup` event has the same limitation. Claude Code skips `mcp_tool` hooks on those events without calling the tool. You can confirm in the debug log, which records:

```text
mcp_tool hooks are not available for the 'SessionStart' hook event (no MCP client context)
```

For `Setup`, the log shows the same message with `Setup` as the event name.